**Writing an on-call runbook. What can make Anthropic switch off a Managed Agents webhook endpoint automatically, and what does recovery look like?**

Three triggers auto-disable an endpoint:

- It answers with a `3xx` response, which disables it immediately.
- Its URL resolves to a non-public IP at connect time, which also disables it immediately.
- Deliveries fail continuously for a sustained period.

Each trigger sets `disabled_reason`, so the runbook's first step is to read that value. All three cases can be reversed from the Console, where endpoints are managed under Manage -> Webhooks. Turning the endpoint back on does not replay the events emitted while it was disabled. Add a final step that lists or fetches the affected resources to recover the state changes you missed.